Each time a public library's catalog importer applies a correction that Claude requested, it sends a plain chat message saying "done." The developer wants a reply that is tied to the specific edit.

With the text editor tool on the Claude Messages API, that reply is a `tool_result` block. After carrying out a `str_replace` edit (replacing one string in a file with another), the application makes a new request. It contains the earlier messages, then Claude's assistant turn with its `tool_use` block, then a user message holding the `tool_result`. The `tool_use_id` must match the `id` of the `tool_use` block:

```json
{
  "role": "user",
  "content": [
    {
      "type": "tool_result",
      "tool_use_id": "toolu_01PqRsTuVwXyZAbCdEfGh",
      "content": "Successfully replaced text at exactly one location."
    }
  ]
}
```

A short confirmation like this one is enough for `content`.